A developer at a language-learning company wants several teams' Claude setups in Slack to load a plugin that Anthropic published. She searches the Plugins API for its ID and finds nothing, because that API doesn't list Anthropic's plugins.

A before-and-after comparison on a Claude Tag Bundle reveals the ID. A Bundle gives Claude tools in attached Slack channels and workspaces, and its plugins are readable through the Claude Tag API (beta, Claude Enterprise organizations only). She picks a Bundle that should run the plugin and reads its list with the Python SDK:

```python
client = anthropic.Anthropic()

before = client.beta.organization.claude_tag.bundles.plugins.retrieve(
    "capp_011CZkZjLP1cWxj5EtMmdgbq"
)
```

Next she adds the plugin to that Bundle in claude.ai and repeats the read. The `plugin_` ID that newly appears in `plugin_ids` is the one she wants, and it works with her other Bundles too.